The capability profile, part of group 7 of the onboarding interview in Anthropic's Claude for Manufacturing plugin, feeds the manufacturability check and bid/no-bid recommendation of the `customer-inquiry-intake` skill. It captures materials run and explicitly not run, processes done in-house versus outside, the size envelope, the tightest tolerance by process, and certifications with expiry dates where relevant. Tolerances must be demonstrated, not aspirational, because they are the basis for declining work. Without this group, bid/no-bid degrades to a constraint-free recommendation and must say so.